# How to page through Glean search results

The enterprise-search skill in anthropics/claude-tag-plugins gets ranked results from Glean's `POST /rest/api/v1/search`. Further pages are requested with a `cursor`, an opaque token that the server issues.

1. Send the first request with no `cursor`. Put the search terms in `query`, which is required for meaningful results, and the desired count in `pageSize`.

```json
{
  "query": "vacation policy",
  "pageSize": 5,
  "requestOptions": {"facetBucketSize": 10}
}
```

2. Read `results`, which are ranked best-first. The server may return fewer than `pageSize` asked for.
3. Check the boolean `hasMoreResults`, which says whether another page exists.
4. If there is one, send the request again with the response's `cursor` copied verbatim into the request's `cursor` field.
5. Stop when you reach the last page, whose response has no `cursor`.

Optional request fields can accompany these calls. `timeoutMillis` sets a timeout on the server side, and a request that exceeds it gets a `408`. `maxSnippetSize` hints at the snippet length in characters, `disableSpellcheck` turns off auto-correction of the query, and `requestOptions` holds filters and hints.

Responses include more than results and paging data. `requestID` is for correlating a call with server logs, and `backendTimeMillis` reports server processing time. A search-level `trackingToken` is also returned. `facetResults` gives facet bucket counts, which real Glean returns and which are optional on other backends.